Samir has inherited a fleet from a departed administrator and needs to find every place that might be steering Claude's coding sessions, beyond the desktop app's own profile.

For Code, the embedded Claude Code interface in Claude Desktop on third-party (3P), Claude Code can also be configured directly through four sources:

- a `managed-settings.json` file
- an OS configuration profile for Claude Code
- a Windows registry policy under `HKLM\SOFTWARE\Policies\ClaudeCode`
- server-managed settings, when the Claude API is the inference provider

Samir checks each one that fits his devices and provider. The audit matters because Claude Code treats any of these as the administrator policy for a Code session that has it. By default it then ignores the managed policy values that Claude Desktop supplies, except in a session that gets `code` settings from a Claude apps gateway.